The Messages API is the common ground for Anthropic's SDK tool runner, the helper that handles Claude's agentic loop, error wrapping and type safety. Its support reaches all seven platforms: the Claude API, Claude Platform on AWS, Amazon Bedrock, Amazon Bedrock (bedrock-runtime), Claude Models on Google Cloud (Anthropic managed), Claude Models on Google Cloud (Google managed) and Microsoft Foundry. On each one it covers all models and is in beta. Managed Agents, the other supported API, is listed on two of the seven.